**No second-step prompt when linking an account**

Testing with her own work account, Ingrid, an administrator at a shipping broker, linked Microsoft 365 to Claude and was never asked for a second verification step. Her existing rule lists specific applications by name.

Claude's Microsoft 365 connector supports multi-factor authentication (MFA) through Microsoft Conditional Access, and MFA is enforced when the member signs in to connect. An existing MFA policy may not apply to that sign-in, for example because it targets specific applications, as Ingrid's does, or because it has conditions that can skip MFA there. In either case the fix is a separate policy, with no conditions, that requires MFA for the two Claude applications. The check happens at connection; later requests are made by Claude's servers.